Every tool call in one Anthropic triage experiment landed on the same two tools, the agent's own, which stayed loaded in all configurations. Catalogs of definitions from public MCP servers brought the total as high as 502 tools, and none of those added tools was called or searched for. Accuracy sat at 15 to 18 correct issues out of 20 in each run. This was the tool search measurement on Claude Sonnet 5 from August 19, 2026, and what it quantifies is the price of definitions that an agent carries without using.